# Worked example: tuning `unreadable` and `not_checked` in shadow mode

A Claude Enterprise organization uses Inference hooks, which ask its AI security server to allow or deny traffic before Claude processes it. It is adding file checks (beta) and a rule on Microsoft Purview sensitivity labels. The draft rule denies two values of `file.sensitivity_labels.type`, `unreadable` and `not_checked`, and an Owner wants to see the effect first.

She notes the current **Mode**, selects **Shadow mode** under **Failure handling**, turns on **Check files**, and turns on **Enforce verdicts**. The badge **Shadow mode — not blocking** appears. The server now rules on real traffic as if enforcing, while denied requests still reach the model, as do requests made when the server is down. Since **Validate tool calls** is on, tool call frames arrive as well, and every call goes unblocked. She knows that an occasional file can be refused even now, for example when Anthropic can't read the organization's settings.

Two groups of denials need review.

**`unreadable`** marks files that can hold a label where none could be read. The group can include unlabeled old Office files, damaged files, and encrypted newer Office files or password- or key-protected PDFs lacking a readable label. Allowing it would let a member pass the rule by encrypting a document.

**`not_checked`** means that Anthropic skipped the read or it didn't finish, which is also the answer for label-capable files during a pause in the beta label reads. Harmless files land here at times. Allowing it would admit labeled files on every skipped or failed read, including files built to break the read.

After choosing a verdict for each group, she restores the **Mode** she noted, **Block the request**. **Allow the request** also ends shadow mode. Because enforcement is on, denies block again.